**Claude in Chrome: where it can be turned on**

Claude in Chrome lost one activation route in Claude Code 2.1.290 (October 5, 2026): a project's settings files could no longer turn it on. The release named three ways to use instead. They were the `--chrome` flag, the `/chrome` command, and the person's own user settings.

```bash
claude --chrome
```